**The permission setting in Claude Science**

The permission setting in Claude Science controls how independently Claude works. You find it in the message box, and it offers two options, **Auto** and **Manual**. Auto has Claude continue without asking about each step, with automated safety checks before most actions. Manual has Claude ask before it uses new tools or opens new sites. Claude Science adds plugins and interactive viewers to Claude, and Claude writes and runs code in the chat to analyze your data.